**Worked Example: Champions from Pilot to Launch Day**

Priya is rolling out Claude Cowork, Anthropic's product for delegating multi-step work to Claude, at a company with finance, marketing and operations departments. She needs champions, meaning enthusiastic adopters who drive adoption among their peers.

**Selection.** Anthropic recommends 2–3 champions per department or team, identified as part of the pilot group, so Priya's target is between six and nine people. She looks for two signals: employees already experimenting with AI tools, and employees who volunteered for the pilot. She picks three in finance, two in marketing and two in operations.

**Preparation.** All seven receive early access so that they are fluent before launch. Priya gives them talking points on how Claude Cowork differs from Chat, whom to contact for help, and how to report issues. She opens a channel just for champions, where they trade wins, tips and common questions, and she plans how to recognize and reward their contributions.

**Two weeks out.** The chief operating officer sends the leadership message. It explains what Claude Cowork is, why the company is adopting it and what people can expect, and it stresses delegating real work over simply chatting. Priya follows with the training schedule and self-service resources, and each department learns who its champions are.

**Launch day.** IT has already pushed the Claude Desktop app through the company's MDM (device management) tool, so Priya confirms that the app is in place. Had it not been pushed, she would have sent the onboarding guide with install instructions. She announces the support channel and the office hours schedule, and the seven champions stay available in their departments for first-time setup and questions.